**Turning traces off without losing configuration**

An organization can stop a Claude API telemetry destination from receiving traces while leaving the rest of its configuration intact. The destination, which is an OTLP/HTTP endpoint registered for OpenTelemetry export, holds on to its other settings while traces are off. One boolean in the destination's trace settings governs this: true means that traces are received and false means that they aren't. On the `TelemetryDestination` object, that boolean is `traces.enabled`.